**Why not just pass `compaction:` when I build the tool runner, like I would with `messages.create`?**

The Anthropic Ruby SDK's beta tool runner doesn't allow it. A runner sends many requests in a loop, and with the `compaction` param set on it, every one of those requests would compact the conversation again.

Use `#compact_before_next_turn` instead. It schedules a single compaction, a summary that replaces the messages so far, to run once the current turn has finished. It takes the same config that `compaction:` takes, and it needs the runner to be created with `betas: ["compact-2026-09-04"]`, since the runner won't add that beta itself.